**Language reference: sending a user profile ID on Google Cloud (Google managed) and on `bedrock-runtime`**

Teams that maintain Claude clients in several languages meet different names for the same job: attaching a user profile ID so that a request is attributed to an end customer. The table covers two cases. The middle column shows how to create the SDK client for Claude Models on Google Cloud (Google managed). The right column shows the option for adding `user_profile_id` to the body with an earlier SDK version on Amazon Bedrock `bedrock-runtime`.

| Language | Google managed client | Earlier `bedrock-runtime` SDK option |
|---|---|---|
| Python | `AnthropicVertex` | `extra_body` |
| TypeScript | `AnthropicVertex` | `body` |
| C# | `AnthropicVertexClient` | `MessageCreateParams.FromRawUnchecked()` |
| Go | `vertex.WithGoogleAuth()` | `option.WithJSONSet()` |
| Java | `VertexBackend` | `.putAdditionalBodyProperty()` |
| PHP | `Anthropic\Vertex\Client` | `extraBodyParams` |
| Ruby | `Anthropic::VertexClient` | `request_options: {extra_body: {...}}` |
| Rust | `vertex::Client` | `.extra_field()` |

The two columns place the ID differently. On the Google managed platform it belongs in the `anthropic-user-profile-id` header and stays out of the body. Install the latest version of the client, hand the ID to its user profile argument, and the client writes the header.

On `bedrock-runtime`, the ID is a body field, and two cautions apply. First, the TypeScript and C# options overwrite the whole body, which means the value you pass must hold all request fields plus `user_profile_id`. Second, in any language, change nothing else in the body: the request URL is derived from `model` and, when streaming, from `stream: true`.